# Questions from administrators of Code Review for Claude Code

Code Review for Claude Code reviews GitHub pull requests for organizations on Team and Enterprise plans, unless zero data retention is enabled. It connects through the Claude GitHub App.

**A new PR shows no check run. What should I look at?**
Four things can explain it. The repository may not be listed and enabled in admin settings. The trigger may be Manual, in which case someone has to comment "@claude review". The PR may be a draft, and drafts aren't reviewed. Finally, the Claude GitHub App may have lost access to the repository in your GitHub organization's settings.

**The app has the right access, yet repositories are still absent from the admin panel. What next?**
Disconnect GitHub at https://claude.ai/customize/connectors/yours and then connect it again. Should the problem continue, send your organization name and your GitHub organization name to Anthropic's Support team.

**Our GitHub Enterprise Cloud organization restricts access by IP address. Must we turn on IP allow list inheritance?**
No. As an alternative to enabling inheritance for installed GitHub Apps, you can add the ranges to the allow list manually. Use the published Anthropic API IP addresses, which also serve for configuring other firewalls.

**Where can I see review activity across the organization?**
Open https://claude.ai/analytics/code-review. The dashboard shows PRs reviewed per day over a selected range, Cost weekly, Feedback (comments auto-resolved because someone addressed the issue), and a Repository breakdown of PRs reviewed and comments resolved.